**Changing tools in Ruby without rewriting `tools:`**

Rewriting the `tools:` parameter in the middle of a conversation has a cost: the prompt cache is missed for all content sent up to that point. The `inline-tools-2026-09-15` beta offers another route, in which a tool change travels as a message and the original `tools:` value is untouched. The Anthropic Ruby SDK's beta tool runner (`client.beta.messages.tool_runner`) sends such messages through `#add_tools` and `#remove_tools`. Enabling the beta is the caller's job, with this argument to `tool_runner`:

```ruby
betas: ["inline-tools-2026-09-15"]
```